The colors of the Claude Code interface start from `"auto"`, the value that follows the terminal's light or dark background, until first-run setup is complete. That setup stores whichever theme you choose. Afterward, an absent value falls back to `"dark"` rather than `"auto"`. To change the colors later, open `/config` and use the **Theme** row, or write the `theme` key in any settings file:

```json
{"theme": "light"}
```